**Can I have Anthropic enable Continue with Claude for just my QA people?**

My plan was to get the connector sign-up dialog box switched on, limit it to a few testers, and widen access later. I'm also nervous that trying it out will trigger a review too early.

**Answer:** You can't restrict it that way. In the signing in with Claude beta, once Anthropic turns on the dialog box for your connector, there is no way to limit it to testers. Use your connector's test page on claude.ai first. That page displays the **Continue with Claude** dialog box every time you click **Connect** or **Test again**, so you can repeat the flow. Testing there doesn't start a review.